The roles Anthropic assumes on a customer-owned Amazon S3 bucket for Enterprise Frontier Safeguards (EFS, beta) can't change three things: the lifecycle rules, versioning, and the bucket policy. The policy is where the `NobodyHardDeletesSlabVersions` statement lives, which denies `s3:DeleteObjectVersion` under `slab/` to every person and role. Anthropic's roles therefore can't remove that statement, turn versioning off, or alter the rules that permanently delete old versions.